**A Sonnet thread in Claude Tag that ended up on Opus**

A Slack thread with Claude Tag began on a Sonnet model and is now running on the newest Opus model the organization allows. One cause is that a member sent `@Claude !fast`, the command that enables fast mode (faster output, higher cost per token) for a thread. Threads on a non-Opus model are shifted to that Opus model when the command is used. Sending `!fast off` ends fast mode but doesn't return the thread to its earlier model.